A restaurant group's menu-costing app has a coordinator agent that assigns supplier pricing to one helper and portion math to another. Chefs want a chat-style log of what the coordinator asked and what came back.

Two events on the primary thread of a Claude Managed Agents (beta) session, streamed at `/v1/sessions/{session_id}/events/stream`, supply that log.

| Event | Meaning on the primary thread | Fields |
| --- | --- | --- |
| `agent.thread_message_sent` | The primary agent gave a subagent a task or follow-up message | `to_session_thread_id`, `to_agent_name`, `content` |
| `agent.thread_message_received` | A subagent sent the primary agent a report or question | `from_session_thread_id`, `from_agent_name`, `content` |

The app shows `content` in each bubble and the agent name as its label. It groups conversations by thread ID, since the primary agent can call several copies of one subagent. These meanings hold for the primary thread; event names are relative to the stream they appear on.